**Q: Experienced OTel user here. I want my sampler to decide by endpoint for Anthropic SDK calls. Are method and route available at span start, or filled in later?**

They're available at the start. The Anthropic SDK sets `http.request.method` and `http.route` when it starts an `anthropic.<resources>.<method>` span, so an OpenTelemetry sampler can use both attributes in its decision. That span pattern is the `CLIENT` span that the SDK emits for methods that send a request, such as `anthropic.models.list` or `anthropic.files.upload`. A sampler could, for example, keep the spans for file uploads while sampling model-listing calls at a lower rate, based on the route and the HTTP method.